An education startup is making an agent that drafts feedback on student essays. The team's wish list is phrased by exclusion: no shell, no fetching pages, no searching online, and everything else left available.

That list maps directly onto how Claude Managed Agents (beta, header `anthropic-beta: managed-agents-2026-04-01`) describes a restricted agent. In the `agent_toolset_20260401` entry, which gives the agent its built-in tools, `"default_config": { "enabled": true }` keeps tools on by default. The `configs` array then names just the tools to remove, each marked `"enabled": false`.

```json
{
  "type": "agent_toolset_20260401",
  "default_config": { "enabled": true, "permission_policy": { "type": "auto" } },
  "configs": [
    { "name": "bash", "enabled": false },
    { "name": "web_fetch", "enabled": false },
    { "name": "web_search", "enabled": false }
  ]
}
```

The tools that stay on need no entries of their own. The team puts this object in the top-level `tools` array of `POST https://api.anthropic.com/v1/agents`; it also sets the `auto` permission policy, under which a call can pause for approval.